A translation agency has a Slack channel where staff write in six languages, and Claude should reply in whichever one was used. The agency's developer wants to store that rule from a script.

Setting up the channel through the Claude Tag API does it. The API, in beta for Claude Enterprise organizations, configures Claude Tag, which is Claude answering mentions in Slack. In the Python SDK:

```python
client = anthropic.Anthropic()

channel = client.beta.organization.claude_tag.slack_channels.create(
    slack={"workspace_id": "T01ABCD2EFG", "channel_id": "C05HJKL6MNP"},
    settings={"instructions": "Answer in the language of the question."},
)

print(channel.id)
```

Both values inside `slack` are Slack's own IDs. The workspace ID is `slack.workspace_id` from `client.beta.organization.claude_tag.slack_workspaces.list()`, and the channel ID comes from the channel's details in Slack. The response is a `slack_channel` object whose API `id` looks like `slch_011CZkZmRt4vNq8sHbYw2KdX`.